While inspecting saved transcripts, the author of a fitness-coaching app on Claude Haiku 5.5 finds response blocks that look blank and adds a cleanup step to discard them. Those are `thinking` blocks. Their text is empty by default and the `signature` field carries the reasoning, so skipping blocks with empty `thinking` text is filtering thinking blocks.

Haiku 5.5 has preserved thinking, the Claude API check on reasoning replayed in later requests, and code that filters or reorders `thinking` or `redacted_thinking` blocks is a source of breaks. The blocks that are kept must form a contiguous window of the original sequence. Dropping from the front, the back or both is fine, while a block removed from the middle, or a reorder, fails the block after the gap. `prefix_diff.py` prints such cases as `CHAIN-BREAK`. Removing the cleanup step and replaying the blocks verbatim, in order, avoids the problem.